After two teams merged their code for a car-rental system, one Java class ended up with annotations from both: one team used Jackson, the other Swagger. A developer edits the Swagger side, and the schema sent to Claude doesn't change.

The Claude Java SDK reads both families when deriving a JSON schema for structured outputs: Jackson Databind annotations and Swagger Core (OpenAPI 3) `@Schema` and `@ArraySchema`. If a Jackson annotation and a Swagger annotation set the same schema field, the Jackson one takes precedence. Make the edit on the Jackson annotation, or remove that annotation so the Swagger value has no rival.

Precedence concerns only a shared schema field. Below, Jackson sets the description and Swagger sets the format:

```java
@JsonPropertyDescription("The day the car is returned")
@Schema(format = "date")
public String returnDate;
```